At a company that builds invoice-matching agents, a developer started a worker from a newly opened terminal with an `ant beta:worker` command and the environment's key. He passed `--profile cma-server`, the profile from his `cma-server-admin login` sign-in, but forgot to set the server address. The worker contacted `api.anthropic.com` instead of the team's self-hosted Claude Managed Agents server.

The environment key should now be replaced. `ant beta:worker` commands in the `ant` CLI ignore `--profile`, and without `ANTHROPIC_BASE_URL` a request can go to `api.anthropic.com` along with any key, secret, or other data in it. With single sign-on, environment keys are created by a caller with the `admin` role or the server API key, so he brings in an administrator.

Before starting the worker again, he sets the variable to the URL that `login` used:

```bash
export ANTHROPIC_BASE_URL=https://cma.example.com
```